**`compaction_control`: totals from a five-ticket run**

`compaction_control` is the parameter that enables SDK-based context compaction in the Anthropic Python SDK (version 0.74.1 or later): once token usage passes a configurable threshold, the conversation history is replaced by a summary. In the Claude Cookbook tutorial "Automatic context compaction" (November 24, 2025), an agent using it processed five support tickets in 26 turns. Compaction happened 2 times. The run used 82,171 input tokens and 4,275 output tokens, or 86,446 tokens in total. For Opus 4.6, the tutorial recommended server-side compaction instead.